After an SDK upgrade, a vineyard's harvest-report generator stops using the saved login on its server. The same server also has workload identity federation variables set.

The cause is a changed ranking. With no credential passed in code, the Python `anthropic` v2 and TypeScript `@anthropic-ai/sdk` v1 clients for the Claude API (version `2026-10-21`) treat the active profile on disk as the last source they try. That profile is the one the `active_config` file names, otherwise `default`, and it now comes after the federation variables.

TypeScript v0 put it ahead of them. Python v1 did so when `ANTHROPIC_CONFIG_DIR` was set or an `active_config` file existed. In Python v2, setting `ANTHROPIC_PROFILE` to the profile's name keeps using it, since a named profile outranks federation. `ANTHROPIC_API_KEY` and `ANTHROPIC_AUTH_TOKEN` still come first if either is set.